**Q: What goes inside the memory folder that the productivity plugin's memory-management skill sets out? I'd like to know the layout before I open it.**

The `memory/` directory, which is the skill's deep-memory tier, holds one file and three subdirectories:

```
memory/
  glossary.md      ← Full decoder ring (everything)
  people/          ← Complete profiles
  projects/        ← Project details
  context/         ← Company, teams, tools
```

"Decoder ring" is the skill's name for `glossary.md`, the full list that maps shorthand to its meaning. The `people/` folder keeps complete profiles, `projects/` keeps project details, and `context/` covers the company, its teams and its tools. This layout comes from Anthropic's anthropics/knowledge-work-plugins repository, where `memory/` complements the shorter working-memory file `CLAUDE.md`.